A trainee patent agent is helping with applications headed to offices in the United States, Europe and the United Kingdom. He keeps needing to check how each office instructs its examiners, and he would like to look this up while working in Claude.

The connector from DeepIP, an AI patent intelligence platform, includes this kind of reference material. Its Claude marketplace listing says it gives Claude search and retrieval over IP-office examination guidelines and manuals, and it names three: the MPEP (the US Manual of Patent Examining Procedure), the EPO Guidelines (from the European Patent Office), and UKIPO material (from the UK Intellectual Property Office). These sit alongside the connector's patents, file histories and case law.

The trainee adds the DeepIP URL that matches his region as a custom connector in Claude, then signs in with a DeepIP account. The connector's tools are read-only retrieval.